**Claude Code Bash sandboxing on macOS**

Bash sandboxing, the Claude Code feature that limits where Claude's shell commands can write and which websites and servers they can connect to, runs on macOS with nothing to install. The packages the feature needs depend on the operating system, and macOS needs none. A Mac user can go straight to choosing a sandbox mode and turning sandboxing on.